**Keep-alive requests with occasional pauses (Claude Sonnet 5.5)**

Keep-alive requests are extra Claude API calls that refresh the 5-minute prompt cache so that it survives a pause. Anthropic measured them on Claude Sonnet 5.5 in a 20-issue triage job, sending each with `max_tokens` set to 1. Compared with the 1-hour cache setting, keep-alive sessions cost 16% less on average when 5% of turns were paused and 8% less when 10% were paused. Those pauses lasted 6 to 32 minutes.